**Telling a Claude Managed Agents session the user's timezone**

To give an agent a fact such as the user's timezone as system-level context, wrap the sentence in a text item and send it to the session as an event. In the Python SDK for Claude Managed Agents, which is in beta, the event type is `system.message` and the method is `client.beta.sessions.events.send`. This works only where the model supports that event.

```python
client.beta.sessions.events.send(
    session.id,
    events=[{
        "type": "system.message",
        "content": [{"type": "text", "text": "The user's current timezone is America/New_York."}],
    }],
)
```